Get artifact metadata supplies the title for a `claude_artifact_published` activity in the Compliance API feed (GET `/v1/compliance/activities`) when the artifact is not a Code Artifact, that is, when `claude_published_artifact_id` does not start with `cart_`. Look up the activity's `claude_artifact_version_id` with it. Two limits apply: that id is absent when the publish isn't linked to an artifact version, and the lookup stops working once the artifact is deleted.